**How much of a PDF Claude analyzes on Amazon Bedrock**

Claude's PDF processing on Amazon Bedrock covers the entire content of the PDF that it receives. It can process multi-page documents that have complex layouts, images, and structured information. In the Claude Academy example, Claude was given a PDF of the Earth Wikipedia article with the instruction "Summarize this document in one sentence" and summarized it successfully.